Nothing in the code of a podcast show-notes generator changes models, yet its logs show turns answered by a different Claude model, and occasionally by another provider's model. The developer wonders whether to restart the conversation or clean the history each time.

Switches can happen without the application asking. A router, a fallback after a refusal or a server-side fallback can change the model, and another provider's model can take a turn. In every case, keep sending the whole conversation. Under preserved thinking, available on models such as Claude Fable 5.2 and Claude Opus 5.6, the API drops any thinking block (returned reasoning) that the current model can't use, without an error.

Two cases need care. A turn that holds a `fallback` block has its own rule for which blocks to leave out when it is sent back. A switch can also pick a model that doesn't accept system messages.